A procurement manager is buying an AI writing tool. His company's policy forbids suppliers from training models on company data, yet the supplier's terms allow training unless the customer says otherwise. He wants to know whether the internal policy is enough to protect them.

The `/vendor-ai-review` skill, in the `ai-governance-legal` plugin of Anthropic's `anthropics/claude-for-legal` repository, lists this among the common conflicts that Claude checks for when comparing vendor terms with a company's AI policy. The pattern is a policy that prohibits vendor training on the company's data, set against vendor terms that permit it by default.

According to the skill, the fix belongs in the contract, which "needs explicit prohibition or opt-out confirmation." The manager therefore needs either a clause that prohibits training or a confirmation that the company has opted out. Claude flags the mismatch, and a lawyer reviews the draft and decides.